**Permissions, roles, audit log types: which reference lists them?**

Permissions, roles, and audit log types are the three kinds of information that one Claude Platform reference brings together. They belong to the Google Cloud offering whose requests go to `claude.googleapis.com` and whose Claude API is run by Anthropic. A project owner with a question on any of the three opens the page named "IAM permissions for Claude Models on Google Cloud (Anthropic managed)". The name matters, because each of the two Google Cloud offerings of Claude has its own IAM roles.